The QuickDesign skill, part of the `quickdesign` plugin in Anthropic's claude-plugins-community repository, includes a reference rule for empty results from Spy Brands, QuickDesign's competitor ad library. The rule fires when this search returns nothing:

```bash
quickdesign spy brands --search "<X>"
```

Claude is told to confirm with `AskUserQuestion` that the user wants the brand added. It then finds the brand's Facebook page by scraping the homepage, falling back to a web search, and finally asking the user. The last step registers the brand with `quickdesign spy add <fb-input>`.